The Zoom plugin's `scribe` skill, found in the anthropics/knowledge-work-plugins repository under the partner-built plugins, includes a webhook-driven ETL pipeline among its scenarios for Zoom AI Services Scribe. ETL stands for extract, transform, load. In this scenario the transcripts that Scribe produces are written to your own database or search index. The skill's core workflow notes that batch jobs can report status through webhook notifications as an alternative to polling job or file status.